**Q: Our platform team wants to hear how Datadog approached tooling for Claude Code. Who gave that talk, where was it, and was it recorded?**

The speaker was Sesh Nalla, VP of Engineering, and the talk was a Code with Claude session in San Francisco on how Datadog built a universal machine tool for Claude Code. It was recorded, and the session's page on claude.com offers the recording to watch. In it, Nalla shared how Datadog built Temper, which the session description calls a constrained framework producing secure, reusable tools that compound across sessions and teams, in place of the unmaintainable one-off tools that earlier AI coding sessions had produced.